Fitting AI smoothly into the daily routines of software developers, so that they would be more productive and efficient at producing excellent, clean code, was the stated main objective when one developer-tools company started building its product. The statement came from Amar Goel, CEO and Co-Founder of Bito, which brought its AI-powered developer agents to market in 2023.